**Q: Thinking of a cron job that sweeps all our customers' Claude billing links. Worth it, and what's the catch if it runs a lot?**

A scheduled sweep is one of the ways to learn about unlinks in Linked billing, and its benefit is that your product's view of who's linked stays up to date. It matters because customers can unlink your app at any time on their Linked platforms page, and Anthropic doesn't tell you.

The catch is request volume. Checking more often reveals an unlink sooner and costs more requests, so choose the interval by how soon you want an unlink to show. You can also check just before billing a customer or after a request is refused. Claude Platform OAuth is a Beta Service, so behavior can change and it might not suit production use.